# Reference: Zoom Video SDK Error Codes on Linux

The Zoom plugin, part of the anthropics/knowledge-work-plugins repository, lists nine error codes in its troubleshooting guide for the Zoom Video SDK on Linux.

| Code | Name | Meaning |
|---|---|---|
| 0 | Success | Operation succeeded |
| 2 | Internal_Error | SDK method called from wrong thread |
| 7 | Invalid_Parameter | Wrong domain, missing PulseAudio, or missing zoomus.conf |
| 1001 | Auth_Error | Authentication failed |
| 1003 | Auth_Wrong_Token | Invalid JWT |
| 1004 | Auth_Expired_Token | JWT expired |
| 3001 | Session_Join_Failed | Failed to join |
| 3008 | Session_Need_Password | Password required |
| 3009 | Session_Password_Wrong | Wrong password |

**Code 2** appears in full as `ZoomVideoSDKErrors_Internal_Error`. The SDK's API calls must all be made from the GLib main thread, and a method invoked from a `std::thread` or other background thread returns this code. The guide's remedy is to schedule such calls with `g_idle_add()`.

**Code 7** comes back from `sdk->initialize(initParams)` in three situations. The domain may lack its protocol, as `"zoom.us"` does; the required form is `"https://zoom.us"`. PulseAudio may not be running, which headless Linux requires. Or the file `~/.config/zoomus.conf` may be missing.

**Codes 1001, 1003 and 1004** relate to authentication, with 1003 and 1004 pointing at the JWT, the token an app presents to join a session.

**Codes 3001, 3008 and 3009** relate to joining. The last two form a pair: 3008 reports that the session needs a password, and 3009 reports that the given password is wrong. The password is set with `session_context.sessionPassword = "password";`.